# How to clear a refused search in Claude Code

Claude Code can refuse a Grep or Glob search after the permission check, when it cannot confirm that the search still covers what was approved. Read the reason in the tool result and take the matching step.

1. **Retry after an expired check.** `its permission check expired before it ran (too many concurrent file operations). Retry.` means Claude Code evicted its record of the approval while many file operations ran at once. A retry triggers a fresh permission check.

2. **Retry after a deny-rule path moved.** `a path one of its Read deny rules is written through changed while the search was being prepared. Retry.` appears when a `Read` deny rule (a permission rule that blocks reading) names a path passing through a symlink, and that link changed during preparation.

3. **Stop whatever rewrites the search root.** `its symlink resolution changed after permission was checked` can mean that a symlink at the search root, or along the path, was replaced after the check. If it recurs on one path, find the build tool or file watcher responsible, or ask Claude to use the resolved path in place of the linked one.

4. **Read the operating system code.** `it could not be opened (EACCES) — it is unreadable, or is being replaced concurrently.` tells you the search root exists but would not open. The code in parentheses is the operating system's error.

5. **Install ripgrep.** The search program's binary is `rg`. When Claude Code cannot resolve it to an absolute path, it reports `ripgrep was found only by name on PATH, and a search outside the working directory cannot apply your Read deny rules in that configuration`. Install ripgrep with your package manager so that `rg` resolves to an absolute path on `PATH`, or keep searches under the working directory.